**Get Tunnel example response**

Get Tunnel (`GET /v1/tunnels/{tunnel_id}`) in the Claude API has an example 200 response with six JSON fields: `id`, `archived_at`, `created_at`, `display_name`, `domain` and `type`. In it, `type` is `"tunnel"`, while `archived_at` and `created_at` are timestamps. The endpoint fetches an MCP tunnel and is part of the research-preview Tunnels API, which requires `anthropic-beta: mcp-tunnels-2026-06-22` and may change without a deprecation period.

```json
{
  "id": "id",
  "archived_at": "2019-12-27T18:11:19.117Z",
  "created_at": "2019-12-27T18:11:19.117Z",
  "display_name": "display_name",
  "domain": "domain",
  "type": "tunnel"
}
```